**Q: My understanding is that stubbing `curl` isn't enough when testing the claude-agent-sdk-python build scripts, and that I also need a fake home directory. Is that correct?**

That's correct. The `verify` skill in claude-agent-sdk-python calls for stub versions of `curl`, `bash` and `powershell` placed on a temporary `PATH`, and it also has you launch the script under `env -i` with an isolated `HOME`. The isolation matters because of `find_installed_cli()`. Without it, that function could discover the real `claude` binary on your machine and copy it into `src/claude_agent_sdk/_bundled/`. The stubs stand in for the real installer commands, while `env -i` and the separate `HOME` keep your existing binary out of the script's reach.